**I'm new to fund operations and just opened the statement-auditor plugin. What does nav-tieout need before it can start, and what does it do with those things?**

The nav-tieout skill in Anthropic's financial-services repository starts from two inputs. The first is a generated statement for a limited partner (LP). The second is the fund's NAV (net asset value) pack for the same period, which Claude reaches through the nav MCP. With both in hand, the skill instructs Claude to recompute the LP's capital account independently. Claude then sets its own figures against the statement and compares the two line by line.